**Is there a Claude plugin for working with my Firestore database, or would I have to build something myself?**

There is one. It's called Firestore Native, and it is listed in the Claude plugin marketplace on claude.com, at https://claude.com/marketplace/plugins/firestore-native. The listing describes its purpose in a single sentence: "Connect and interact with Firestore databases, collections, and documents." That wording covers three kinds of Firestore object, from the database as a whole to the collections and the individual documents. The marketplace also marks Firestore Native as "Anthropic verified." If your goal is to connect to Firestore and interact with the data stored there, Firestore Native is the name to look for in the marketplace.